How can a scientist get analysis help on sensitive data while keeping that data unshared? How should a request be phrased so that the answer shows its code, assumptions and sources for checking? And once an entire workflow is delegated, how is the output tested for trustworthiness? These three skills are the stated learning outcomes of the Claude Academy course AI Fluency for Scientists (beta).